Noor deleted the wrong user group by mistake. She plans to set things up again, but she cannot recall which Claude Code configuration the group had or where it stood in the priority order.

The Claude Compliance API keeps those details. When a group with an assigned Claude Code managed-settings profile is deleted, `GET /v1/compliance/activities` returns an `org_claude_code_managed_settings_assignment_deactivated` activity. An excerpt:

```json
{
  "type": "org_claude_code_managed_settings_assignment_deactivated",
  "group_id": "rbac_group_...",
  "profile_id": "cmsp_...",
  "rank": 0
}
```

`group_id` is the tagged ID of the deleted group, and `profile_id` is the tagged ID of the profile that was assigned to it. `rank` is the group's place in the ranked list of assignments. Counting starts at 0, so `0` means first and `2` means third. The `rank` field is optional and may be null.